A "just fix it" culture across the whole company is one of the outcomes that Anthropic's customer case study credits to Gumroad's use of Claude. The other two it names are better customer support and faster shipping of features. Behind all three, the study says, is the digital-creator e-commerce platform's aim in using Claude: letting every member of the team have a meaningful impact on the product.